**Same edited conversation, Claude Sonnet 5.6: a 400 when sent directly, no error in a batch. Bug?**

No, batches follow a different rule. Models with preserved thinking run a prefix check, which fails when `system`, `tools`, or an earlier message changed after Claude produced a thinking block you're sending back. On a direct request with `prefix_mismatch_behavior` unset, Claude Sonnet 5.6 returns a 400 error for that failure.

The Message Batches API is an exception to the per-model results. A batch item that doesn't set `prefix_mismatch_behavior` gets no error, and the API can drop the thinking blocks that failed. An error-free batch item therefore doesn't show that its thinking passed the check.